**Q: Whose job is it to deal with the custom connectors that still point at a compromised MCP tunnel in Claude Enterprise, and where is that done?**

That task belongs to an Owner (Owner or Primary Owner), not to the engineer who runs the stack. The Owner opens **Organization settings > Connectors** at https://claude.ai/admin-settings/connectors and removes each custom connector that points at the tunnel domain. If the tunnel's connectors are already removed, the Owner skips this step.

The removal applies to a tunnel that has been archived. Archiving is permanent, so the connectors are added again later, with new URLs, when the replacement tunnel is set up.